**`low` effort first, `high` effort for failures**

The `low`-then-`high` pattern is a two-pass way to run work on Claude Platform. Every task goes through once at `low` effort, a check such as a test suite or verifier identifies the failures, and only those tasks are repeated at `high` effort. It depends on having outputs that can be checked. Compared with running all tasks at `high`, Anthropic's internal tests showed about 40% lower cost and an unchanged pass rate, a directional result rather than a guarantee.